An agent's token can gain values beyond its credential's scope without anyone approving, if a self-hosted Claude Managed Agents server is configured for it and the OAuth authorization server allows it. The request comes from an MCP server, in the form of an `insufficient_scope` error. It isn't confined to one MCP server or one agent: every MCP server under the same `agent_identity.wag.authorization_servers` entry can do this for any agent's token. The values available this way are those in the entry's `allowed_step_up_scopes` list.